# Prerequisites for Prompt Engineering with Claude

Prompt engineering is the practice of revising a prompt so that a model's output better meets a goal. Anthropic's prompt engineering guide for Claude assumes that the developer arrives with three things already in hand:

1. **Success criteria.** A clear definition of what success means for the use case.
2. **Empirical tests.** Some ways to test Claude's outputs against those criteria.
3. **A first draft prompt.** A starting prompt that the developer wants to improve.

A developer who is missing any of the three should spend time establishing it first, before trying to refine a prompt. For the first two items, the Claude docs page titled "Define success criteria and build evaluations" offers tips and guidance.

The third item has a shortcut. A developer with no draft can produce one using the metaprompt recipe from the Claude Cookbook. This recipe is a prompt generator notebook, stored as `misc/metaprompt.ipynb` in the `anthropics/claude-cookbooks` GitHub repository, and it opens in Google Colab.

Having the prerequisites does not mean that every shortfall calls for a prompt edit. The guide concentrates on success criteria that can be controlled through prompt engineering. Some criteria, and some failing evals (tests of output against the criteria), are better addressed by other means, so a developer should ask whether the prompt actually governs a given criterion before rewriting it.